# Worked example: Claude Code on a team's internal tooling

A team reviews code at `reviews.example.com`, receives HTTP hooks (hooks that target a URL) at `hooks.example.com`, and serves a third-party model through a custom `ANTHROPIC_BASE_URL`. Its project settings read:

```json
{
  "prUrlTemplate": "https://reviews.example.com/{owner}/{repo}/pull/{number}",
  "allowedHttpHookUrls": ["https://hooks.example.com/*", "http://localhost:*"]
}
```

**A pull request link.** For pull request 123 in the repository `acme/shop`, Claude Code fills the template from the PR URL. The footer badge and the tool-result summary point to `https://reviews.example.com/acme/shop/pull/123` and not to `github.com`. The available placeholders are `{host}`, `{owner}`, `{repo}`, `{number}` and `{url}`. When Claude mentions `#123` in a message, that text stays as written. A GitLab merge request link retains its GitLab URL, and a URL with no `/pull/<number>` shape is not rewritten.

**Three hooks that the list covers.** A hook aimed at `https://hooks.example.com/build` matches the first pattern, where `*` is a wildcard. A hook written as `https://HOOKS.example.com./build` matches too, since hostnames are compared without regard to case and a trailing dot is treated as DNS treats it. A hook aimed at `https://other.example.com/build` matches nothing, so it does not run, assuming no other settings file adds a pattern for it. Had the key stayed unset, every URL would have been allowed.

**A commit.** `attribution.commit` is unset, so the default trailer applies. The third-party model ID matches no Claude model, which produces `Co-Authored-By: Claude Code <noreply@anthropic.com>`. A model recognized as Claude but of unconfirmed version would appear as `Claude` alone.